**`[runner:fatal]` on authentication failure**

`[runner:fatal]` is the log tag under which a Claude Code self-hosted runner records the rejection reason when its authentication fails. Look for it when a runner, the process that hosts cloud sessions inside your network, doesn't appear in its environment. Two things need confirming in that situation: the host can reach `api.anthropic.com` over HTTPS, and the environment secret is current. Self-hosted environments are in public beta on Team and Enterprise plans.